A data engineer defining fields for automated listing review has typed one-word notes beside each field and plans to write the real instructions later in a separate prompt.

In the content moderation pipeline from the Claude Cookbook guide "Content policy enforcement with Claude", those notes are the instructions. The extraction schema lists the typed facts that can be known about a piece of content, and its field descriptions do double duty. At runtime they are the extraction instructions Claude follows when it reads text and images into fields. At compile time, when Claude turns written policy into rules, the compiler reads the same descriptions to decide which field a policy clause maps to. Both Claude stages in the Python pipeline therefore depend on them. The guide's advice is to write each description as if briefing a careful reviewer.